**How to separate billed failures from rejected requests in Python**

Replaying `thinking` blocks to a Claude model with preserved thinking triggers a prefix check: the system prompt, tools and earlier messages must match what produced each block. Send the beta header `thinking-binding-controls-2026-08-01` on Messages API requests, then handle two paths.

**1. Successful responses.** Read `input_transformations`, found next to `usage` at the top level of the body. Under the header, thinking-capable models return it on every response, and it is the contract for dropped or failed blocks. Here `message` is the parsed JSON message:

```python
def failed_but_billed(message: dict) -> list[str]:
    return [
        entry["path"]
        for entry in message["input_transformations"]
        if entry.get("type") == "thinking_mismatch_allowed"
        and entry.get("reason") == "prefix_binding_mismatch"
    ]
```

Each returned path is a block that failed the check on a request that raised no error. The model received it unchanged and it was billed. Claude Fable 5.1 can do this, for example, when `prefix_mismatch_behavior` is not set. The filter skips unfamiliar `type` and `reason` values on purpose, since later checks add more.

**2. Streams.** Pass the `message` object from `message_start`. The array shows up again in the final `message_delta` only after a mid-stream server-side model fallback.

**3. Rejections.** With the field set to `"error"`, a mismatch returns a 400 and no output. The text opens like this:

```text
messages.7.content.0: Invalid `signature` in `thinking` block. The block is bound to a different conversation.
```

It goes on to advise removing the block or setting `thinking.block_binding.prefix_mismatch_behavior` to "drop_block". Exclude this error from automatic retries, because an unchanged body fails the same way.